**Q: I committed `CLAUDE_CODE_PROCESS_WRAPPER` to our repo's `.claude/settings.json` so the whole team would get the launcher on checkout. Nothing happened. Bug?**

It's deliberate. Project and local settings can't configure Claude Code's corporate launcher, because a file committed to a repository must not be able to put a binary in front of every Claude Code process on the machine.

Claude Code ignores `CLAUDE_CODE_PROCESS_WRAPPER` in `.claude/settings.json` and `.claude/settings.local.json`, and writes a warning to the debug log. Switching to the `processWrapper` key won't help, since Claude Code never reads that key from those files.

Move the `env` block to `~/.claude/settings.json` for a single machine, or to managed settings to deploy it to every machine in your organization.